Which servers should be opened up to Claude? A port operator's developer has three candidates: a berth-schedule tool that demands a login, a quick prototype with no login at all, and the identity service that handles sign-in.

For a Claude Enterprise MCP tunnel, a route (a name and internal URL under `gateway.config.routes` in `values.yaml`) should point only at an MCP server that requires OAuth. The berth-schedule tool qualifies, and the prototype gets no route.

The identity service is the authorization server, the one other kind of server that may be routed, and only if sign-in needs it. OAuth sign-in through the tunnel needs that route in either of two cases:

* The authorization server is inside your network.
* Its source-IP allowlist blocks Anthropic.

The port's identity service sits on the internal network, so the developer adds a route for it alongside the berth-schedule one.